**Ankra plugin for Claude**

Ankra is a plugin in the Claude marketplace whose listing describes its job as "Build, ship and operate Kubernetes with Ankra." The plugin connects Claude to the hosted Ankra MCP (Model Context Protocol) server. That link runs through the connector included with the plugin, which is itself named Ankra and connects to `platform.ankra.app`. Agent skills and slash commands for Kubernetes work on Ankra come in the same package.